**Briefing: outside contributions to anthropics/claude-code-playground**

The GitHub repository anthropics/claude-code-playground is a collection of Claude Code setups, skills and demos maintained by the Anthropic DevRel team. Its CONTRIBUTING.md opens by thanking readers for their interest and then states that outside contributions are not being accepted yet.

The team gives two reasons. The repository is a playground that the DevRel team shares as-is, and the team does not have the capacity to review outside changes. As a result, a pull request from someone outside Anthropic may be closed without any review.

Readers who find an idea they like are pointed elsewhere. In the words of CONTRIBUTING.md: "If something here inspired you, the best thing to do is build on it in your own repository."

Acceptance of an outside pull request is not ruled out entirely. If the team does accept one, a check for the Contributor License Agreement (CLA) asks the contributor to sign first. That check is the CLA Assistant workflow, and it is not limited to outsiders: it also checks pull requests from Anthropic staff, asking each contributor to sign the agreement kept in `CLA.md`.

One further expectation applies regardless of affiliation. Everyone who takes part in the project is expected to follow its Code of Conduct, which is kept in `CODE_OF_CONDUCT.md`.